**Q: I'm building an application that embeds Claude Code through the SDK. Since `modelPricing` is managed-only, can my app provide its own price table at all?**

It can, under specific conditions. `modelPricing` is the setting that makes Claude Code report spend at supplied rates instead of list price. A host application that embeds Claude Code and sets `CLAUDE_CODE_PROVIDER_MANAGED_BY_HOST` can pass a table of its own through the SDK's `managedSettings` option.

Claude Code uses that table only when both of these hold: no managed source sets `modelPricing`, and the version is v2.1.246 or later. An organization's managed value therefore wins over your app's table. The version requirement is also higher than the v2.1.242 that `modelPricing` itself needs.